# How to audit what an agent wrote to a memory store

Use this procedure when a memory store attached to a Claude Managed Agents (beta) session holds content you didn't expect. It takes place entirely in the Claude Console and needs Developer or Admin access, because only those roles can use the session viewer.

1. **Find the candidate session.** Go to `platform.claude.com/sessions`. All of the workspace's sessions appear there, and the agent, creator, and creation time shown for each help you narrow the list. Status, token usage, and cost are listed as well. Select the session to open the viewer.
2. **Open the Resources tab** in the Inspector, the side panel with details about the session. For each mounted memory store, it shows the container path, the memories in the store, and the changes this session made to them.
3. **Check the agent's surroundings.** The same tab gives the container paths of mounted files and repositories, the skills attached to the session's agents, and whatever files the agent wrote to `/mnt/session/outputs`.
4. **Review tool activity.** The Tools tab lists the tools that the session's agents are configured with, each with call counts, failures, and median duration. Select a tool to list its calls, then jump from a call to its place in the transcript, where tool inputs and results are shown.
5. **Scan nearby activity.** Each mark on the timeline minimap is selectable and takes you to its event.
6. **Record the finding as a link.** Append `?event={event_id}` to the session URL, replacing the placeholder with the event's ID, so that the session opens at that event.